**Team and user tools in the Linear connector for Claude**

The Linear connector for Claude includes four tools that concern teams and users in Linear. Teams are covered by `list_teams` and `get_team`, and users by `list_users` and `get_user`. Each pair follows the same naming pattern, with one list tool and one get tool. The names appear in the connector's Claude marketplace listing, which describes managing team workflows in Linear with natural language.